# The trust model of the Claude Security plugin

A trust model states which inputs a tool assumes are safe. For the Claude Security plugin for Claude Code, published in the anthropics/claude-plugins-official repository on GitHub, the model is written into the plugin's security policy. That policy opens by saying that the plugin, being a security tool, "is held to the standard it applies to other people's code", and that anyone who finds a vulnerability in the plugin itself should report it.

The central assumption is that the scanned code is trusted. This follows from where the work happens. Both a scan and a fix execute inside the user's Claude Code session and with the user's permissions, and the plugin adds no isolation layer of its own. Whatever the session loads from the repository's directory takes effect as usual, including its `.git/config` and its `.claude/` settings and hooks.

Two consequences follow for a repository written with hostile intent. The plugin does not try to prevent such a repository from influencing a scan. And anything that happens downstream of one falls outside the scope of security reports about the plugin.

Protection against doubtful code therefore has to surround the session rather than come from the plugin. For code that the user does not fully trust, the policy's instruction is to sandbox the whole session first. It suggests sandbox-runtime, found at github.com/anthropic-experimental/sandbox-runtime, which enforces filesystem and network restrictions at the OS level and does so without a container. Instructions for running Claude Code inside it are in sandbox-runtime's own README.